**How much of my MCP Python SDK server do I need to rewrite to try it over HTTP on my own machine?**

Just one line, the `mcp.run()` call that starts the server. Give it a `transport` argument that selects Streamable HTTP:

```python
if __name__ == "__main__":
    mcp.run(transport="streamable-http")
```

With this transport you start the server yourself, so run it in a terminal and keep it running:

```bash
python path/to/server.py
```

You can tell it is ready when this line appears:

```plaintext
INFO:     Uvicorn running on http://127.0.0.1:8000 (Press CTRL+C to quit)
```

The one-line change is enough for a test on your own computer. Hosting the server for other people needs more, including sign-in and the `host` and `allowed_hosts` settings.